**How to map with a frontier model and execute with a lighter one, following Impel**

Impel, an automotive AI company, described a two-tier pattern in Anthropic's case study. The steps reflect what Chief of Staff Benjy Kest reported about Impel's own systems.

**Step 1: Pick the work that needs reasoning.** Impel uses its own verticalized models and a mix of foundation models. Claude receives the complex, reasoning-intensive tasks that span large datasets and multiple systems.

**Step 2: Give unmapped work to a frontier model.** Kest said: "We use frontier models like Opus 5 and Fable 5.1 where stronger reasoning matters most: designing new agents, navigating messy context, solving workflows we haven't mapped before."

**Step 3: Expect it to decide.** Kest called Fable "much more opinionated than the other models, in a good way," since it tends to make decisions instead of staying neutral or referring back to the user. He found that helpful because "it's usually right." He also said smarter models need less babysitting and more often get the right output on a first attempt, even with less context, though he tied that to how much users want to stay in the loop.

**Step 4: Capture the map as a skill.** Kest had Fable map every object, field and relationship in Salesforce into a reusable skill that lighter models can reference.

**Step 5: Test a lighter model on the proven flow.** Impel tries models like Sonnet once a flow is proven and routinely finds them sufficient as executor agents. For a quick Salesforce question Kest uses Sonnet: "It references the skill Fable made and performs almost five times better, and the reliability is almost 100% at this point."